Listing sessions or reading their transcripts in a Claude Enterprise organization depends on sending the right kind of key. Two things must be true of it: it is a Compliance Access Key, and it holds the scope `read:compliance_user_data`. Neither `/v1/compliance/apps/sessions/local` nor `/v1/compliance/apps/sessions/remote` is open to an Admin API key (`sk-ant-admin01-...`). The Compliance API answers a session request made with that key type by returning 403 Forbidden.